**List Session Threads (Claude API, Managed Agents beta)**

List Session Threads is a beta endpoint of the Claude API for Managed Agents. It uses the HTTP `GET` method and returns the threads that belong to a single session. The session is named in the URL through one path parameter, `session_id`, which is a string.

```
GET /v1/sessions/{session_id}/threads
```

Each call covers the one session whose ID appears in the path.